**Design decisions before adding screen share to a Zoom Video SDK for Web app**

The partner-built Zoom plugin for Claude, published in the anthropics/knowledge-work-plugins repository, has a guide to screen sharing with the Zoom Video SDK for Web. Four questions drawn from it are worth settling before writing the feature.

*Where will shared content appear?* Reserve a dedicated element in the layout. Screen share does not use the canvas or container that holds video; it gets a separate one.

*How will the app show another person's share?* There are two choices. With `startShareView`, the app passes in a canvas and the sharer's user ID, and the share is rendered on that canvas; the guide marks this approach as legacy. With `attachShareView`, the app passes the user ID and receives a VideoPlayer element to append to a container; this is the recommended approach on SDK 2.2.10 and later. Displaying several shares at once, also available from 2.2.10, is shown using `attachShareView`.

*Is the user allowed to share right now?* The host controls this and can restrict sharing, for example with `lockShare(true)`, which leaves only the host able to share. The app should therefore look at `getSharePrivilege()` and `isShareLocked()` first, ahead of any call to `startShareScreen`, the method that sends the user's screen to others. The `share-privilege-change` event reports when the host changes share settings.

*Will sound travel with the picture?* Passing `audio: true` to `startShareScreen` shares system or tab audio. That depends on a user gesture, since browsers insist on user interaction for sharing audio, so the design needs a control the user operates, such as a share button.